# Briefing: Inference hooks for Claude Enterprise

**What was announced.** On August 5, 2026, Anthropic introduced inference hooks, a feature that provides inline data loss prevention (DLP) for Claude Enterprise. "Inline" here means that content is checked on its way to the model, before the model receives it. The feature became available the same day, in beta, for Claude Enterprise customers.

**What it covers.** An organization's compliance team can use inference hooks to inspect every prompt and every tool call response, and to enforce policy on them, before they reach Claude. Coverage spans Claude Enterprise surfaces, among them chat, Claude Code and Claude Cowork. Anthropic describes the feature as a single enforcement layer for every Claude Enterprise surface, one that needs neither separate integration work nor an agent for each product.

**Who decides.** The choice to block or allow belongs to the organization's own DLP server. Claude's role is enforcement: it applies the server's decision in real time, and content that has not been approved is blocked before it reaches Claude.

**A customer's view.** Anthropic's announcement quoted Andrew Grimmett, Vice President of Information Security at Bandwidth. He said that inference hooks "add a checkpoint to inspect what's flowing to Claude in real time, before the model ever sees it." Grimmett added that this "lets us safely move faster on AI without giving up control."